`"platform"` and `"application"` both mark tools run on Anthropic's side in `tool_info.type`, the field that classifies each tool in an Inference hooks tool call frame (Claude Enterprise only). With `"platform"`, the Claude API runs the tool while it serves the request. With `"application"`, Anthropic runs the tool as part of the application that made the request. An AI security server will also see `"client"`, the value for any tool that no other value describes, usually one run by the application calling Claude.